**Requesting specific features explicitly**

Requesting features explicitly is a step in moving prompts from earlier Claude generations to current ones, including Claude 4.6 and later models and Claude Haiku 4.5. It means naming each specific feature you want in the prompt itself. Animations and interactive elements are the typical cases: when you want them in the output, ask for them directly. A prompt for a landing page, for instance, would say that the hero area should animate and that the pricing table should respond to clicks.